**Q: I'm an admin for our Claude organization. Some staff already clicked "Always allow" on connectors in Claude for Outlook. Can I make Claude ask them anyway?**

Yes, provided the add-in connects directly to Anthropic. Admins of a Claude organization can remove the "Always allow" button from connector approval cards at three levels: for all connectors, for a single connector, or for some of a connector's tools.

Where the button has been removed, users see a card reading "Your organization requires approval each time this tool is used." Earlier choices don't get around it. Claude asks for approval even when the user had already selected "Always allow" for that connector.